`docker compose exec cma-server` runs the workflow `sched` commands of self-hosted Claude Managed Agents on Docker Compose. Run it from the directory that holds `docker-compose.yml`. This version lists the open dynamic workflow runs (beta):

```bash
docker compose exec cma-server sh -ec '
  case "$(uname -m)" in x86_64) plat=linux_amd64 ;; aarch64) plat=linux_arm64 ;; esac
  exec "/opt/cma-server/bin/$plat/cma-server" sched -config /etc/cma-server/config.yaml runs'
```

The `case` line maps the output of `uname -m` to a platform, `x86_64` to `linux_amd64` and `aarch64` to `linux_arm64`. The next line uses that platform in the path to `cma-server`.